After upgrading a booking application to a newer version of the same framework, Ravi finds that a test written for the old date formatting now fails. His instinct is to call the test outdated and move on.

For a same-stack uplift, the `modernize-verify` command of Claude Code's code-modernization plugin compares the new results with the recorded baseline:

```
python3 "${CLAUDE_PLUGIN_ROOT}/scripts/baseline_diff.py" analysis/$system/BASELINE.md --junit <results folder>
```

A test that pins the old version's behavior and fails on the new one counts as a difference, not a test bug. A person decides each case, and Claude never edits or approves. Ravi has three choices: fix the code, update the test, or approve the change in a table headed "Approved differences" in `BASELINE.md`, with these columns:

```
| Test | Reason |
```